**Fixed fields of the workspace-limited `AllowAnthropicCMEKCrypto` statement**

`AllowAnthropicCMEKCrypto`, in the form that limits an AWS KMS key for Anthropic's customer-managed encryption keys (CMEK) to listed workspaces, allows one Anthropic role to perform `kms:Encrypt` and `kms:Decrypt`. The grant is subject to the organization and compartment checks in its `Condition` block. These fields precede that block:

```json
"Sid": "AllowAnthropicCMEKCrypto",
"Effect": "Allow",
"Principal": {
  "AWS": "arn:aws:iam::915198916910:role/anthropic-cmek-client-us"
},
"Action": ["kms:Encrypt", "kms:Decrypt"],
"Resource": "*",
```